A developer setting up the `.env` file for a Zoom Contact Center integration works from nine standard keys. Three cover OAuth: `ZOOM_CLIENT_ID`, `ZOOM_CLIENT_SECRET` and `ZOOM_REDIRECT_URI`. Three hold entry IDs for routing: `ZCC_CHAT_ENTRY_ID`, `ZCC_VIDEO_ENTRY_ID` and `ZCC_ZVA_ENTRY_ID`. The last three are API keys: `ZCC_CAMPAIGN_API_KEY`, `ZCC_WEB_API_KEY` and `ZCC_SCHEDULED_CALLBACK_API_KEY`. This list comes from a reference file in the contact-center skill of the Zoom plugin, which lives under `partner-built/zoom-plugin` in Anthropic's knowledge-work-plugins repository on GitHub.